`claude setup-token` prints a token that lets CI run Claude Code on a Claude Enterprise credential. Run it while signed in to the Enterprise organization:

```bash
claude setup-token
```

Then set the printed value as `CLAUDE_CODE_OAUTH_TOKEN` in the CI environment. This step exists because pipelines and scripts don't use `/login`. A team migrating from Claude Console has one alternative: keep a Console org and its API keys for automation, and move only the interactive developer seats. Until one of the two arrangements is in place, the current CI credentials should stay.